Jamal inherited a retailer's deployment that connects Claude to internal inventory tools. He needs to replace its tunnel token and wants to understand the options passed to the provisioning command.

The command is `setup init` in MCP Tunnels (private beta). Two flags are required: `--api-url`, the Anthropic API base URL (also read from `API_URL`), and `--api-token`, a token with tunnel scope (also read from `API_TOKEN`). `--output` takes `dir:/path` or `k8s-secret:NAME` and defaults to `k8s-secret:mcp-gateway`. `--cert-duration` sets server certificate validity and defaults to `2160h` (90 days).

`--token-version` solves his task. It is a change-detection string with no default, and a new value triggers tunnel token rotation. On Docker Compose, he increments it in `docker-compose.yaml`, exports a fresh `API_TOKEN`, runs the commands below, then revokes that API token:

```shell
docker compose run --rm setup
export TUNNEL_TOKEN=$(sudo cat tunnel-data/tunnel-token)
docker compose up -d cloudflared
```